**Q: Do I need to enable mods in Claude Code? What version?**

There's nothing to enable. Mods, the plugins that change how Claude Code looks and behaves through event handlers, are on by default. The version you need depends on where you use them:

* **Terminal**: Claude Code v2.1.287 or later. Run `claude --version` in your shell to check, and update Claude Code if yours is older.
* **Claude Desktop app**: the app includes its own copy of Claude Code, and mods work there from v2.1.286. In a local session in the Code tab, enter `/status` and read the **Claude Code** row, which shows a version such as `2.1.286`. Update the Desktop app if yours is older.

Check the version in the place where you use mods.